**Q: Does Claude Code's `ListPlugins` tool show the plugins I installed on my machine with `/plugin`? I assumed that's what it's for.**

No, that assumption is mistaken. `ListPlugins` lists the plugins enabled on your claude.ai account. Plugins that you installed locally with the `/plugin` command are not what it reports.

Claude Code 2.1.275 improved the `ListPlugins` tool description to make this distinction clear, so that Claude knows the tool covers account-enabled plugins and not locally installed ones. The improvement in that version was to the description, the text that tells Claude what the tool does.